Asked how long it takes to swap a tool on the mills, a veteran estimator shrugs and gives a round number from memory. Nobody has timed it. The cell supervisor beside him wants to know whether that guess will end up looking like a measurement.

Under the `onboarding` skill of the Claude for Manufacturing plugin, it must not. Every setup and tool-change figure in the machining data carries one of two labels:

```
basis: measured
basis: assumed
```

An estimator's ballpark is recorded as assumed, never as plant data, so this one gets `basis: assumed`. The skill gives its reason: an assumed 0.5-minute tool change once explained a 36% hours gap, and nobody could see that it was a guess. Since the `quote-build` skill derives hours from this data, the label keeps a guess visible as a guess.